Lena tweaks her document search settings many times a day and reruns the whole test suite after each edit, which eats her afternoon. She needs to know which half is slow.

Timings in the Claude Cookbook guide on retrieval augmented generation (RAG), published July 2, 2024, show the gap. In its recorded run, scoring retrieval for 100 questions finished in about 6 seconds. The end-to-end evaluation, which generates an answer and then has a Claude model judge it, took about 5 seconds per question, an estimated 8 minutes or so for all 100. That run used Claude 3 Haiku for generation and Claude 3.5 Sonnet as judge.

Since the guide's Python functions `evaluate_retrieval` and `evaluate_end_to_end` are separate, Lena can run only the first while tuning search. The guide suggests skipping the full end-to-end evaluation to conserve tokens, and warns that full runs may hit rate limits depending on usage tier.